The Clinical Trial Protocol skill in anthropics/healthcare includes an interactive sample size calculation, described in its README as statistical power analysis. It also makes research-driven recommendations, drawing on ClinicalTrials.gov and FDA guidance documents. The calculation does not settle the number: the README still requires biostatistician review and sample size validation before a clinical study proceeds.